Removing an agent's system prompt or description in Claude Managed Agents (beta) is done by sending a null value in an update, since leaving a field out preserves it. In Python that means `system=None` or `description=None`, and in JSON it is `null`. An agent must always have a model and a name, so `model` and `name` accept replacement values but can't be emptied. For all four fields, a newly supplied value replaces the stored one.